**What error will our logs show if a budgeted request slips through to Claude Opus 5.6?**

*We're flipping the model ID next week, and some jobs may still send `budget_tokens`. I'd like to recognize the failure.*

Look for a 400 error from the Messages API. When `claude-opus-5-6` receives a thinking budget, meaning `thinking: {"type": "enabled", "budget_tokens": N}`, the message reads:

```text
"thinking.type.enabled" is not supported for this model. Use "thinking.type.adaptive" and "output_config.effort" to control thinking behavior.
```

The second sentence is the repair. Change the thinking type to `"adaptive"`, and replace the budget with an effort level in `output_config.effort`, the setting that controls how much the model thinks. Jobs written for Claude Opus 4.6, 4.5 or 4.1 are the ones to check for budgets.